`scvi.model.MULTIVI` creates the MultiVI model from a registered MuData object of RNA and ATAC data. The scvi-tools skill of Anthropic's bio-research plugin builds it with 20 latent dimensions and two layers each for the encoder and decoder. Training uses `max_epochs=300`, early stopping with a patience of 10, and `batch_size=128`. Plotting `model.history['elbo_train']` is how training is checked.

```python
model = scvi.model.MULTIVI(
    mdata,
    n_latent=20,
    n_layers_encoder=2,
    n_layers_decoder=2
)
model.train(
    max_epochs=300,
    early_stopping=True,
    early_stopping_patience=10,
    batch_size=128
)
model.history['elbo_train'].plot()
```